# Troubleshooting the Microsoft 365 connector in Claude Desktop on 3P

These entries concern the bundled connector that Claude Desktop on 3P (third-party) enables through a `managedMcpServers` entry with `server` set to `microsoft365`.

**Labeled email is still readable on some devices.** The `sensitivityLabels` array blocks Outlook email and Word, Excel, PowerPoint, PDF and MP4 files in OneDrive and SharePoint that bear the listed Purview labels. Older app versions block files alone, or nothing, so update every device first.

**A blocked file's name appears in search.** Search can reveal a file name or an email's headers until Microsoft has indexed the label.

**A Teams message or calendar event got through.** Labels are not checked on Teams messages, calendar events, site pages, meeting transcripts, new files or new email, nor on files in a folder being moved, copied or deleted.

**A labeled .doc attachment was not blocked.** Attachments are checked by the email's label. Word, Excel, PowerPoint and PDF attachments get a second check by their own label, but .doc, .xls and .ppt do not. Files are checked by extension.

**OneNote items fail.** With labels configured, OneNote, Loop and Whiteboard items are refused.

**Everyone was asked to sign in again.** Changing `continuousAccessEvaluation` causes this. Its default, `enabled`, requests Microsoft Graph tokens valid for up to about 28 hours and revocable within minutes, while `disabled` keeps one-hour tokens.

**Access ends when a user leaves the office network.** A Conditional Access policy on IP named locations or Global Secure Access compliant networks cuts off tokens presented from elsewhere. Without such a policy, a tenant gets no network-based replay protection.